A data steward at a nonprofit has to explain to her finance director how Claude would locate the right table, read it and check its contents. The Datarails FinanceOS connector's listing names the tools involved. For finding and reading data there are six:

```
list_data_models
list_business_metrics
list_aliased_fields
get_fields_by_id
get_data_by_alias
get_data_by_id
```

The list_ tools cover data models, business metrics and aliased fields, while the get_ tools cover fields and the data itself, with data available by alias or by id. For profiling, there are two tools split by field type:

```
profile_categorical_fields
profile_numeric_fields
```

One handles categorical fields and the other numeric fields, in line with the listing's description that users can profile data quality.